Priya runs engineering at a logistics company on a Claude Team account. Her developers' changes get an automated review from Claude's Code Review, and she wonders whether she has any say in how closely it looks, since some projects seem to need more scrutiny than others.

She does, provided she holds the Owner role. Anthropic announced in the Claude changelog that Code Review now has three review levels: Quick, Standard and Deep. A review level sets how thorough Code Review is, and Owners are the ones who choose it. Quick is a lighter pass, Standard balances depth, speed and cost, and Deep is the most thorough pass. The changelog entry, titled "Code Review now has three review levels," lists the feature for the Team and Enterprise account types, so Priya's account type is covered.